An engineer has built phone apps for years and waits on colleagues whenever a feature needs work outside the app. She wonders whether to stay in her lane or branch out.

At DoorDash she would likely be nudged to branch out. Co-founder Andy Fang said in an "Office Hours with Boris Cherny" conversation that teams do not necessarily need everybody to be a domain expert, and that people should be encouraged to be "as fluid across the code base as possible."

He gave mobile as the concrete case. DoorDash encourages a lot of its mobile engineers to try to be more full stack, and Fang said this was a lot more accessible than it had been even a year earlier. He also said domain expertise remains important, and he called the shift toward generalists a mindset change that people need to get more comfortable with.